**I'm looking at `spend_summary` on an increase request from the Claude API and `amount` is `null`. Am I safe telling this member they have no limit at all?**

You can say so only for that one period. The `spend_summary` on a `spend_limit_increase_request` is a per-member row of the effective-limit report, the same kind of row that `GET /spend_limits/effective` returns. Each row covers a single `period`: `"daily"`, `"weekly"` or `"monthly"`. An `amount` of `null` means that no limit applies for the row's own `period`. Periods resolve independently, so another one may still cap the member. For instance, a daily row with a `null` amount does not rule out a monthly limit on the same person.